Claude Code fetches an organization's Enterprise Admin Console settings when the developer signs in, whenever it starts, and hourly during an open session. Administrators can view Anthropic's records of those fetches beside each developer's name and email, with the Claude account ID, the Claude Code version, and the time in every entry. This visibility applies when the organization has usage analytics turned on.